**We're still pinned to a Claude 4 model. Must we upgrade before adding MCP servers to our agent?**

That depends on the exact model ID. The MCP connector in Claude Managed Agents (beta), which connects an agent to Model Context Protocol (MCP) servers, supports six models from the Claude 4 series:

- `claude-opus-4-8`
- `claude-opus-4-7`
- `claude-opus-4-6`
- `claude-opus-4-5-20251101`
- `claude-sonnet-4-6`
- `claude-haiku-4-5-20251001`

If your pinned ID is one of these, you can keep it and declare your servers in `mcp_servers`. Note the date suffixes on the Opus 4.5 and Haiku 4.5 IDs. Any other Claude 4-series model isn't on the supported list.